Before wiring Claude into a bicycle repair shop's booking system, a Java developer wants the smallest possible request object, just enough to say hello and confirm that the imports resolve. She has added `anthropic-java` to the build and doesn't know which classes to pull in.

In the Anthropic Java SDK, a Messages request needs two classes from the `com.anthropic.models.messages` package. `MessageCreateParams` describes the request, and `Model` names the model. The request is assembled as a builder chain:

```java
import com.anthropic.models.messages.MessageCreateParams;
import com.anthropic.models.messages.Model;

MessageCreateParams params = MessageCreateParams.builder()
    .maxTokens(1024L)
    .addUserMessage("Hello, Claude")
    .model(Model.CLAUDE_OPUS_5_6)
    .build();
```

`builder()` opens the chain, `maxTokens(1024L)` sets the token limit as a `long`, `addUserMessage` supplies the user's text, and `model` selects the constant `Model.CLAUDE_OPUS_5_6`. The closing `build()` returns the object that she then passes to `client.messages().create(...)`.